**Q: How long do I have left on Claude Opus 4.5? Planning next year's roadmap.**

Claude Opus 4.5 (`claude-opus-4-5`, full ID `claude-opus-4-5-20251101`) is deprecated and retires on 2027-01-22, so schedule the move before January 22, 2027. Deprecated means the model is on its way to retirement, after which it is no longer available. The suggested replacement is Claude Opus 5.6, model ID `claude-opus-5-6`. That date applies to the Claude API, Claude Platform on AWS, Claude Models on Google Cloud (Anthropic managed) and Microsoft Foundry. Amazon Bedrock and Claude Models on Google Cloud (Google managed) set their own schedules, so a deployment on either of those follows that platform's dates.